A graduate student restarts his notebook several times a day while building a tool that has Claude turn research questions into SQL. He wonders whether his indexed schema is lost at each restart.

With the Python `VectorDB` class from the Claude Cookbook guide "Text to SQL with Claude" (published September 23, 2024), it is kept on disk. The class pickles its VoyageAI embeddings (numeric vectors of text), metadata and JSON-serialized cache of query embeddings to `db_path`, which defaults to `./data/vector_db.pkl`:

```python
def save_db(self):
    with open(self.db_path, "wb") as file:
        pickle.dump(
            {
                "embeddings": self.embeddings,
                "metadata": self.metadata,
                "query_cache": json.dumps(self.query_cache),
            },
            file,
        )
```

When he creates `VectorDB()`, the constructor calls the class's `load_db` method. If the file exists, all three are restored, with the cache parsed by `json.loads`. Otherwise the object starts with empty embeddings, empty metadata and an empty cache.